**Q: I assumed strip profile slides from the fsi-strip-profile skill come out in widescreen 16:9. Right?**

No, they are 4:3. The fsi-strip-profile skill, found in the investment-banking plugin of Anthropic's anthropics/financial-services repository, builds company profile slides for pitch books, and it requires a 4:3 aspect ratio, which it describes as the standard investment banking pitch book format. The skill marks this slide setup as critical.

In PptxGenJS, the library the skill has Claude use to create slides, the setting looks like this:

```javascript
const pptx = new pptxgen();
pptx.layout = 'LAYOUT_4x3';  // 10" wide × 7.5" tall - MUST USE THIS
```

The resulting slide measures 10 inches wide by 7.5 inches tall.